`$client->files` is the entry point to the Claude Files API in the Anthropic PHP SDK. The Files API, which stores uploaded files so that messages can reference them by ID, is out of beta. Calls such as `$client->files->upload(...)` are therefore made with no beta header at all. The header `files-api-2025-04-14` belongs to the beta period and is no longer needed. This header-free form requires version 0.43.0 or later of the PHP SDK.